**Does moving the sandbox onto my own hosts shorten how long Claude Managed Agents keeps conversation history?**

It doesn't. In Claude Managed Agents (beta), the choice between a cloud environment and a self-hosted sandbox changes neither how long the service keeps conversation history nor its compliance coverage.

With both options, the conversation history and tool results go to the Managed Agents service that Anthropic operates. That flow is how the model receives the result of each tool call. A self-hosted sandbox relocates where bash and file tools execute, and the results still come back to the service.

Amazon Bedrock is arranged differently: AWS operates the Managed Agents service there.